**Our Claude Desktop on 3P rollout uses Azure AI Foundry. Can I choose how people log in to Entra, or am I stuck with one method?**

You can choose. In Claude Desktop on 3P (the third-party deployment of the desktop app), the managed-configuration key `inferenceFoundryAuthFlow` decides how Entra ID sign-in runs for the Foundry provider. The app labels it "Entra ID sign-in flow", and it has been available since version 1.19367.0. It is an enum with three values: `device-code`, `browser` and `broker`. Leave it unset and you get `device-code`, the default. `browser` signs the user in through the system browser, and `broker` hands sign-in to the operating system's identity broker, which is not an option on Linux. Each value has its own requirements for the Entra ID app registration.